**Pass/fail rule for a Claude API prompt caching test script?**

Fail when the repeat reads nothing from the cache. The script, known as a cache probe, sends one representative request two times, byte-identical, and exits with a non-zero status if the second response reports `cache_read_input_tokens` of zero. The first request's value is not part of the test. Here is the check in Python, where `send_request()` is your project's own function returning the usage meters as a dict:

```python
import sys

first = send_request()
second = send_request()
print(first, second)

if second["cache_read_input_tokens"] == 0:
    sys.exit(1)
```

When it fails on a short prompt, check the prefix length, because the minimum cacheable prefix differs by model. The probe makes billed calls and may run your tools.